**Did Ruby SDK v2 delete the `Role` enums along with `MessageParam::Content`?**

*A colleague says all the nested message constants are gone.*

The `Role` enum modules stay in the Claude Ruby SDK v2 (API version `2026-10-21`). Three other constants were removed and have replacements:

- For `MessageParam::Content`, use `MessageContentParam`, or `SystemMessageParam::Content` when it's a system message.
- For `BetaMessageParam::Content`, use `BetaMessageContentParam`, or `BetaSystemMessageParam::Content` when it's a system message.
- For `BetaMessageParam::ClearAt`, use `BetaSystemMessageParam::ClearAt`.

To write the full path, put names that begin with `Beta` under `Anthropic::Beta` and the rest under `Anthropic`, as in `Anthropic::Beta::BetaSystemMessageParam::ClearAt`.